A support trainer is leaving the company, and the Zoom Clips she made need to pass to her successor. Ibrahim in IT wants to hand them over through the API and then confirm that the handover finished. His draft permission list contains only plain, suffix-free names.

That draft does not match what the Zoom plugin documents. Its granular scopes reference, in Anthropic's knowledge-work-plugins repository, lists the Zoom Clips transfer endpoints only with admin-level OAuth scopes, meaning permission strings that end in `:admin`. Transferring clip ownership uses `clips:write:transfer_owner:admin`. Checking the status of a transfer task uses `clips:read:transfer_task_status:admin`. Unlike most Zoom Clips endpoints in the reference, neither has a plain form beside it. Ibrahim requests the write scope to move ownership and the read scope to follow the task's progress.